**Q: What does a typical agentic coding session actually look like, step by step?**

Delba de Oliveira's July 22, 2026 Claude Code article, "Building verification loops in Claude Code with skills," says most agentic coding sessions follow a loop. It starts when you ask for a change. Claude then gathers context, takes action, and verifies the results. If needed, it loops back to gather additional context. The article's diagram of this agentic loop numbers three stages: 1. gathering context, 2. taking action, 3. verifying results. The return to context gathering is conditional, so it happens only when it's needed.